Weeks may pass before a team is sure that it has no use for the records its clients wrote between a backup and a restore of self-hosted Claude Managed Agents. Waiting for that certainty is the right course, since removing the records is permanent. On Kubernetes, the removal takes a database administrator login, a connection to the `postgres` database, and a statement that targets the database with the `_upgraded` suffix:

```sql
DROP DATABASE <database>_upgraded;
```